A plain Messages API call, with no beta header attached, is enough for Claude to run code in Anthropic's sandbox when the tool type is `code_execution_20250825` or later. The Python SDK request below shows this:

```python
client = anthropic.Anthropic()

response = client.messages.create(
    model="claude-opus-5-6",
    max_tokens=4096,
    messages=[{"role": "user", "content": "List the first 20 prime numbers using code"}],
    tools=[{"type": "code_execution_20250825", "name": "code_execution"}],
)
```

Older integrations may still carry a header for the code execution tool. That header went with the legacy Python-only type `code_execution_20250522`, and its value is `code-execution-2025-05-22`.